A user of Anthropic's Code Modernization plugin can start a rewrite without naming the module or the target stack. In that case Claude consults the plan file `analysis/$system/MODERNIZATION_BRIEF.md` (with `$system` as the system's name), adopts its target stack, and chooses the first module still lacking a `TRANSFORMATION_NOTES.md` in the earliest phase that uses `transform`. If no brief exists, `INTENT.md` supplies the target. The choice has to be announced to the user. This fallback is written into the `modernize-transform` command.